**Add folder** gives Claude Science code in the virtual machine access to a folder on your computer. The virtual machine is where code runs by default on a Mac or Windows PC, apart from files you haven't added. Select **+** in the message box, then **Add folder**. Code can then read, save, and overwrite files there, and saving needs Claude desktop app version 19.9903.1 or later. Once you allow deleting in that folder, code can also delete files permanently.